**Comparison: two-legged and three-legged Zoom OAuth flows**

The Zoom plugin's OAuth flows guide, in Anthropic's knowledge-work-plugins repository, sorts Zoom's four OAuth flows into two types. In a two-legged flow the app acts on its own. In a three-legged flow a user authorizes the app.

| | Two-legged | Three-legged |
|---|---|---|
| Flows | Server-to-Server (S2S) OAuth, Chatbot | User OAuth, Device Flow |
| Use cases | Backend automation (S2S OAuth), chat bots (Chatbot) | SaaS apps (User OAuth), TV and kiosk apps (Device Flow) |
| Refresh token | None | About 90 days, commonly |

The refresh token row shows that the two types handle renewal differently. User OAuth and Device Flow issue refresh tokens, and the figure of about 90 days is the common lifetime according to the guide, which does not present it as fixed. Neither S2S OAuth nor the Chatbot flow issues a refresh token.

Within the two-legged column, the flows serve different jobs. S2S OAuth is for backend automation. The Chatbot flow, formally Client Authorization, is the narrower one: it is limited to Team Chat bot operations and primarily to the `imchat:bot` scope. The guide describes it as the simplest flow, since the app has only to request a token with its credentials. Its warning for this flow is that, with no refresh token, the app must ask for a new token once the old one expires.

Within the three-legged column, User OAuth suits a SaaS app, while Device Flow suits an app on a TV or a kiosk.